A bot that enters a Zoom meeting without logging in still supplies five values in the Zoom plugin's Linux example: `meetingNumber`, converted from a string by `std::stoull`; `userName`; `psw`, the meeting password; and the flags `isVideoOff` and `isAudioOff`. In the Zoom Meeting SDK for Linux these are fields of `JoinParam4WithoutLogin`, reached through the `JoinParam`, whose `userType` is set to `SDK_UT_WITHOUT_LOGIN`:

```cpp
joinParam.userType = SDK_UT_WITHOUT_LOGIN;
JoinParam4WithoutLogin& params = joinParam.param.withoutloginuserJoin;
```